Can the customer get its data out on leaving a SaaS vendor? Claude answers by checking whether exports come in an open/standard, proprietary-but-documented or "commercially reasonable" format; whether they are self-serve anytime, on request during the term, or only at termination; how many days of export access follow termination; whether export is free, T&M, or priced per-GB or per-record; and whether deletion is certified. A vendor keeping "anonymized" or "aggregated" derivatives is material and gets flagged whatever the team's confirmed stance is. Anthropic's saas-msa-review skill, in the claude-for-legal commercial-legal plugin, defines this exit check.